Telling a Claude Managed Agents session which agent to use can be done with or without a version in PHP. If the ID is all that needs stating, it goes straight into the `agent` argument:

```php
$session = $client->beta->sessions->create(
    agent: $agent->id,
    environmentID: $environment->id,
);
```

To specify the agent's version as well, code written for Anthropic PHP SDK 1.0.0 or later sets that argument to the typed object `BetaManagedAgentsAgentParams::with(id: $agent->id, version: $agent->version)`.